**Q: How many of my reps use Common Room? Which numbers answer that?**

The manager-report skill in the Common Room plugin answers adoption questions with two metrics. `repsActive` counts reps who had any action or page view, so a rep who only looked at pages still counts as active. `repCount` counts the reps covered by the query. Both use the empty grouping, written `groupBy: []`, and `repCount` can also be grouped by `team`. The skill says there is no per-rep grouping for adoption; to check a single rep, the query uses `memberIds`.